Before publishing his first Model Context Protocol (MCP) server, a recipe lookup tool, Arjun wants to describe the software itself: what it is called, which release it is, and where its homepage lives. He is unsure which of these details he must supply.

MCP schema 2026-07-28 defines the `Implementation` interface, which describes an MCP implementation. Only two fields are required, and both are strings: `name` and `version`, the version of this implementation. The other four are optional: `icons`, `title`, `description` and `websiteUrl`, the URL of the implementation's website. Arjun's object is valid with the first two lines alone, and he adds the homepage because he has one:

```json
{
  "name": "recipe-lookup",
  "version": "1.0.0",
  "websiteUrl": "https://example.com"
}
```